The Subframe plugin in the Claude marketplace lists a group of tools for designing, creating and editing UI work. Three carry the design prefix: `design_page`, `design_component` and `design_snippet`. Another three handle creation, namely `create_project`, `create_page` and `create_component`. For changes there are `edit_page` and `edit_component`, and the list also includes a tool named `duplicate`.